Permission policies on custom tools first appeared in the `anthropic` Python SDK at version 2.19.0, so earlier releases lack them. That release is the minimum SDK version, and 3.11 is the minimum Python version, for the async client pattern that answers custom tool calls in Claude Managed Agents sessions, known as the reference custom tool loop.